**Where the spawn-and-dismiss sequence comes from**

Three helpers get spawned and sleep for 1, 2 and 3 seconds; each reports "done, slept Ns" and waits for further instructions. The lead agent then checks that they are running, collects the three reports, dismisses the helpers and closes with a one-line summary. In the Claude Cookbook's async subagents recipe (June 2026, Anthropic Python SDK with asyncio), this order of steps is described in a plain-language prompt to the lead. That prompt is the string passed as `first_user_turn` when `run_spawn_lead` calls the recipe's `run_agent` function.